**Sign-in refused inside WSL2 or through a proxy**

Caleb develops inside WSL2 on a Windows laptop, and Claude Code's `/login` refuses the company server, naming an address he doesn't recognize. His colleague Nadia is refused too, with a message about `NO_PROXY`.

Their Claude apps gateway, the self-hosted sign-in service, sits in a public IPv4 block declared in the `gatewayInternalNetworks` managed setting (Claude Code v2.1.268 or later). For such a gateway, the machine must connect from inside the same block. Claude Code refuses a machine behind NAT, inside a container or WSL2, or on a VPN whose address pool sits outside the block. The refusal names the address the machine connected from, which is what Caleb sees.

The connection must also be direct. Nadia's `HTTPS_PROXY` applies to the gateway host, so `/login` refuses and names the `NO_PROXY` entry to add. She adds that entry and runs `/login` again.